The only systems administrator at a regional school trust faces a long list of security findings in its Defense.com portal. He has one free afternoon and needs to narrow the list: the riskiest items first, then anything that mentions the mail server, then whatever has been handed to a contractor.

He can do this with the Defense.com Threat Analysis plugin for Claude, which connects Claude to a Defense.com portal. The plugin filters threats and security issues in four ways: by risk level, by source type, by assignee or by keyword. Risk level brings out the most serious items, a keyword finds the ones about the mail server, and the assignee filter shows the contractor's share. Source type narrows the list by where a finding came from, as in the query "show me pentest findings".